One of Anthropic's lawyers opens her queue and finds a marketing piece waiting for sign-off. She wants to know why it came to her and whether she has to hunt for every problem from a cold start.

The piece came through the Marketing Material Self-Review Tool, in which marketers have Claude check a draft before sending it to Legal. Anthropic says that when content is submitted for formal review, it is triaged to the right lawyer with the pre-flagged issues attached. Pre-flagged issues are the ones the tool found during self-review, such as publicity rights concerns, overstated claims, or statistical accuracy problems, each labeled low, medium, or high risk.

The lawyer therefore receives the content together with those flags. She still performs the formal review herself, and Anthropic's lawyers read every blog post.